A developer who wants one course that brings together prompting, tool use, RAG (retrieval-augmented generation), agents, MCP (the Model Context Protocol) and production patterns for Anthropic models can find that range on Claude Academy under the title "Building with the Claude API". All of these topics are taught through the Claude API. Anyone planning to take it should know that the course page carries a notice saying the course is retiring soon.